Switching a confidential Claude Platform OAuth (beta) client from an identity provider's JWT to a shared secret changes two body parameters into one. Remove `client_assertion` and `client_assertion_type` (whose value is `urn:ietf:params:oauth:client-assertion-type:jwt-bearer`) and keep `client_id`, which the assertion method also requires. The credential portion of a `POST` to the PAR (pushed authorization request), token or revocation endpoint then looks like this, using `client_secret`:

```json
{
  "client_id": "<client ID>",
  "client_secret": "<client secret>"
}
```